A follow-up demand letter that copies the previous one tells the counterparty that nothing has moved. The new letter should instead push the posture forward through fresh facts, a fresh deadline or a fresh consequence. It still keeps continuity with earlier correspondence by describing the breach, framing the core obligation and naming the transaction the same way, without reusing full sentences. Claude receives this guidance from demand-draft, a skill in the claude-for-legal litigation-legal plugin.